**Spend for exact calendar dates, sliced three ways**

A budget analyst asks Marcus, an organization owner, what the department used between the 3rd and the 17th, first per employee and then per model. Marcus has been approximating from the **24 hours** to **90 days** windows under the **Usage** divider, which doesn't answer the question cleanly.

The **Breakdown** tab of the **Analytics** page in the Claude government organization admin portal fits this request. The tab, which is in beta, shows usage and estimated spend by member, product, or model for days that Marcus chooses himself.

He goes to **Usage > Analytics**, selects **Breakdown**, and sets **First day** to the 3rd and **Last day** to the 17th, well within the 31-day maximum. He sets **Group by** to **Member** and clicks **Apply**, then regroups by model for the second table. The days are UTC days.